Months of old transcripts sit in the archive of an event-ticketing support agent. The team plans a switch to Claude Sonnet 5.5 and hopes those transcripts, recorded on a model without preserved thinking, can reveal whether their history edits will cause trouble.

They cannot. On Claude API models with preserved thinking, each `thinking` block's `signature` records the system prompt, tools and messages that came before it, and the API verifies that record on replay. A block minted by a model without preserved thinking carries no conversation record, so replaying it can never show a prefix break (a mismatch with the earlier conversation), however much the harness edits.

The test conversations must be captured on the target model, here Claude Sonnet 5.5. The probe script `drop_block_probe.py` prints the capture's model ids, and the team should check them before trusting any result.